**Control and invisible characters in tag values**

Control characters and invisible characters are two groups that a project tag value can't contain when it is sent through the Claude Admin API (project tags beta). Tabs and line breaks belong to the first group, along with every other control character. Zero-width spaces belong to the second, and so do the joiners found inside combined emoji. An emoji built with such a joiner therefore can't be part of a value.